Say the `inference` namespace holds several Kubernetes service accounts and just `inference-worker` should reach the Claude API through Workload Identity Federation (WIF). The federation rule should then name it in full, as `system:serviceaccount:inference:inference-worker`. The looser `system:serviceaccount:inference:*`, where the final `*` requests prefix matching, fits only when every account in that namespace is meant to map to one Anthropic service account. Both values are written in the rule's `subject_prefix` field.